**Q: What can I put in the list of subagents for a Claude Managed Agents coordinator? Only IDs?**

Three forms work in `subagents.predefined_agents`, the roster inside a `multiagent_20261001` block (beta; Amazon Bedrock takes only the `coordinator` type). A bare agent ID string such as `"agent_abc123"` references a stored agent. An agent reference of the shape `{type: "agent", id, version?}` does the same with an optional version. The entry `{type: "self"}` lets the coordinator spawn copies of itself, and a roster may hold at most one of these. This Python fragment mixes all three:

```python
"predefined_agents": [
    "agent_abc123",
    {"type": "agent", "id": test_writer.id, "version": 4},
    {"type": "self"},
],
```